Getting traffic back to a state where nothing is retained can't be done by changing the retention setting on a Claude Platform workspace that has your own key attached. Retention is locked on in that workspace, so the route is a fresh workspace that doesn't retain data, with your traffic moved across to it. The lock takes effect when a customer-managed encryption key (CMEK) is attached.